**What a person sees before deciding on a fold**

To decide on a subagent folded into the main agent, the person receives evidence and advice. The evidence is the comparison table, scores with and without the new skill, each changed task and its traced cause, rerouted tasks, main-prompt edits, and skipped work. The advice is a reasoned choice of keeping, fixing, reverting or, for an unclear result, adding reps, plus the upcoming worklist item. That item's token estimate comes from the baseline via `estimate.py` and appears beside the current run's usage. These fill Found and Recommend in the Found, Recommend, Need layout that `SKILL.md` sets for Anthropic's single-agent-loop-kit.